An outdated close date, a deal amount that a recent email or meeting suggests has changed, and a discrepancy in the deal stage all get flagged during HubSpot cleanup in Anthropic's Small Business plugin. The matching fields are `closedate`, `amount` and `dealstage`, and the last of these is read-only and never altered. The owner in `hubspot_owner_id` is only shown to the user, while `hs_next_step` is read and receives proposed updates. These cleanup rules belong to the `crm-autopilot` skill.